Windows Group Policy stores the entire `managedMcpServers` list for Claude Desktop on 3P in a single value capped at 65,535 characters, so embedded connector images should take little room. Each image is a PNG or JPEG encoded as a base64 data: URI, limited to 4,096 characters; PNGs up to 48 by 48 pixels are a good fit. The URI goes in the entry's `icon` setting.

```json
"icon": "data:image/jpeg;base64,<base64 image data>"
```